# The Tool-Use Loop in a TypeScript MCP Client

A Model Context Protocol (MCP) client connects Claude to a server that offers tools. In the TypeScript version of the "Build an MCP client" tutorial (MCP docs, 2026-07-28), the `processQuery` method does this work. It sends the conversation to Claude through the Messages API and repeats for as long as Claude asks for tools.

Every response carries a `stop_reason`, the field that says why Claude stopped. The value `tool_use` means that the response holds one or more `tool_use` blocks, each naming a tool and giving its input. The client runs each one on the MCP server, with `toolArgs` taken from `toolUse.input`:

```typescript
result = await this.mcp.callTool({
  name: toolUse.name,
  arguments: toolArgs,
});
```

`callTool` also validates what comes back against the schema that the tool declared.

Once every call in the response has been handled, two messages join the history, in this order:

```typescript
this.messages.push({ role: "assistant", content: response.content });
this.messages.push({ role: "user", content: toolResults });
```

Two rules shape these lines. The assistant message is replayed exactly as Claude returned it, including any thinking blocks. All of its `tool_use` blocks are then answered together, in one user message of `tool_result` blocks. The Messages API rejects a conversation in which the requests and the results fail to line up.

The loop has a ceiling, the constant `MAX_TOOL_TURNS`. The client runs at most that many rounds of tools for a query. If Claude still wants a tool after the last permitted round, the loop ends and the output gains this note:

```typescript
finalText.push(`[Stopped after ${MAX_TOOL_TURNS} tool-use turns]`);
```